A reviewer opening this comps workbook should find the title, companies, date and units in a header block at the top. Two data sections follow, one named Operating Statistics & Financial Metrics and the other Valuation Multiples, along with a statistical summary for every metric. Sources and methodology are recorded in a notes section. Those are the required contents of the Excel file that Claude is instructed to produce under `/comps`, the comparable company analysis command in Anthropic's GitHub repository anthropics/financial-services.